To change which identity providers an email domain signs in through, an admin of a Claude parent organization edits that domain's routing, and the result takes effect for sign-in immediately on saving. In centralized management (Enterprise plans, beta), a new domain is first added with "Add domain" and verified. The admin then marks every provider the domain should use, clears those it should stop using, and selects "Save". That provider selection opens from the pencil icon in the SSO sign-in at column of the Domains page at admin.claude.com.